No opt-in is needed before a coordinator agent in Claude Managed Agents (beta) can start workflow runs for large, many-piece jobs. The developer's part is to leave the capability on and add a line to the `system` prompt naming the tasks that trigger a run, such as "For a change across many files, start a workflow run that reviews them in parallel." The session should also get a budget. The feature is dynamic workflows, the default on `multiagent_20261001`. Turning it off, when a user declines workflows or wants lower cost, takes this Python value:

```python
multiagent={"type": "multiagent_20261001",
            "workflows": {"type": "disabled"}}
```